**Keeping likely secrets out of commits made through Claude Code**

Files that probably hold secrets are ones that Claude is instructed to leave out when it creates a commit in Claude Code. For newer models, and for commits made in PowerShell, that instruction was added as an improvement in the November 17, 2026 release, Claude Code 2.1.327. It took the form of guidance given to Claude about what not to commit.